The `/semester-handoff` skill in Anthropic's legal-clinic plugin (Claude for Law School Clinics) is meant for the clinic professor or for departing students. The professor runs it to orchestrate the offboarding of the full cohort. Individual students can run it on their own cases if they are transitioning in the middle of a semester, for example because of graduation or withdrawal.